**Two different error codes show up on my 403s when I delete new-style projects through the Claude Compliance API. Same handling for both?**

No, they call for opposite actions. Both arrive as a 403 `permission_error` on a project or file delete in the new projects experience, and `error.details.error_code` separates them:

```python
code = body["error"].get("details", {}).get("error_code")
if code == "organization_requires_own_api_key":
    action = "resend with a key covering only the project's organization"
elif code == "organization_compliance_restricted":
    action = "stop and escalate"
```

In this Python sketch, `body` is the parsed JSON error response. The first code is fixable on your side: repeat the request with a Compliance Access Key that covers only the organization the project belongs to. The second should never be retried. If the content has to be deleted, contact your Anthropic representative.